A print shop runs its order assistant on a Windows machine in the back office. The developer's file guard refuses anything containing `../` and was considered finished until a tester tried backslashes and percent signs.

A handler for the Claude memory tool carries out Claude's file requests on the developer's own storage, and it has to recognize several spellings of directory traversal, meaning an attempt to step outside the memory folder. The handler should:

- require that every path starts with `/memories`;
- reject paths containing `../`, `..\\` or other traversal patterns;
- watch for the URL-encoded sequence `%2e%2e%2f`.

These checks belong in every command. They work alongside resolving the path to its canonical form and confirming that it stays within the memory directory, ideally with the language's built-in path security utilities.